**Why Claude Code output token charges include reasoning**

A Claude Code request can be billed for output tokens beyond the reply itself, potentially tens of thousands of them depending on the model's default budget. Those tokens come from extended thinking, whose tokens count as output for billing. You do not have to enable the feature, since Claude Code ships with it on, a choice made because it markedly improves results on complex planning and reasoning work.